Thousands of streaming-royalty rows land in the conversation each time an independent record label's assistant compares territories, though the label wants only a total per territory. The developer has been truncating query results by hand to hold token use down.

A batch loop in programmatic tool calling removes the need for that workaround. Claude writes a script that calls the royalty tool for each territory within a code execution container. Tool results are passed back to the running code, which processes the large result sets first. Only the aggregated conclusions return to Claude, and leaving out the raw data saves tokens.

On the Claude API, the request needs code execution tool version `code_execution_20260120` or later, plus `"allowed_callers": ["code_execution_20260120"]` on the royalty tool. Claude Opus 5.6 supports the feature. Claude Haiku 4.5 accepts that tool version but doesn't support it.